Late in a sprint, Gabriel finds that his fitness coaching app cannot get its video feature started: the setup is rejected at authentication. His first idea is a loop that repeats the same call until it works.

His React Native app uses the Zoom Meeting SDK, and the Zoom plugin for Claude advises a different order. The lifecycle guidance in this partner-built plugin, found in the anthropics/knowledge-work-plugins repository, says: "If initialization/auth fails, stop and rotate token before retrying." Initialization in that lifecycle is the `initSDK` call, which receives `jwtToken`, `domain` and logging options.

Gabriel drops the loop, since it would resend the same token. On an initialization or authentication failure his code now stops, the token is rotated, and only then is the attempt made again.